**A bearer token in place of an API key**

Callers who authenticate to a self-hosted Claude Managed Agents server through single sign-on drop the `x-api-key` header and pass their token in `Authorization`. Everything else in the request stays the same. Substitute your own token and vault ID here:

```bash
curl -sS --fail-with-body "$ANTHROPIC_BASE_URL/v1/vaults/<vault_id>/credentials" \
  -H "Authorization: Bearer <token>" \
  -H "anthropic-version: 2026-10-21" \
  -H "anthropic-beta: managed-agents-2026-04-01,self-hosted-2026-12-01" \
  -H "content-type: application/json" \
  -d '{"display_name": "Tickets", "auth": {"type": "wag", "mcp_server_url": "https://mcp.example.com/tickets", "scope": "tickets:read"}}'
```

Without single sign-on, the header is `x-api-key: $ANTHROPIC_API_KEY`. Either form creates a `wag` credential, which lets agents reach the MCP server through workload authorization grants (beta).